`ANTHROPIC_AWS_API_KEY` is the environment variable that gives Claude Code a workspace API key for Claude Platform on AWS. Generate the key in the AWS Console under **Claude Platform on AWS → API keys**, then set it:

```bash
export ANTHROPIC_AWS_API_KEY=your-workspace-api-key
```

Claude Code sends the key as `x-api-key`. It takes precedence over SigV4 signing, so any AWS credentials in the environment are ignored. API keys from a separate Claude Console organization don't work here.